**Worked example: one candidate, from status check to recorded decision**

A recruiter using the Greenhouse plugin for Claude needs to settle the next step for a candidate named Priya. Two of the plugin's skills apply, as described in its Claude marketplace listing.

*Finding where she stands.* The candidate-status skill locates Priya across Greenhouse applications. It reports the req (the job requisition) and her status, and it gives her stage as "k of n", her position in the sequence of stages. It also reports days since activity, which scorecards are in and which were started but not submitted, what is next, whom to ask, and her next interview. The listing says that reads respect the recruiter's Greenhouse permissions.

*Chasing a late scorecard.* Suppose one scorecard was started but never submitted. According to the listing, skills preview each nudge, wait for the user's yes, and send nudges only through the user's own chat or email tool. The recruiter therefore sees any reminder before it goes out.

*Preparing the debrief.* The recruiter says "prep the debrief for Priya", the phrase that the listing gives as a cue for candidate-debrief. That skill compiles an evidence brief for this one candidate from Greenhouse scorecards.

*Recording the outcome.* After reading the brief, the recruiter states a decision. Candidate-debrief records that stated decision as a note or a stage move, and it does so only after the recruiter confirms. This follows the listing's general rule that each write is previewed and waits for a yes.